**Which three variables should be cleared before Compose commands?**

*Question:* I recall there being some Anthropic environment variables to remove before upgrading self-hosted Claude Managed Agents on Docker Compose. I cleared the API key. Did I miss any?

*Answer:* There are two more: the base URL and the auth token. Clear all three in the terminal where you'll run Compose commands:

```bash
unset ANTHROPIC_BASE_URL ANTHROPIC_API_KEY ANTHROPIC_AUTH_TOKEN
```

If they're left set, Compose forwards their values to your server, and the server then uses them when it makes model calls. A value you exported for some unrelated work would end up governing your deployment's model requests.